`cache_control` is optional on the wait tool (`wait_20261101`), just as on any other tool in a Claude Messages API request. The wait tool is what Claude calls to pause for a slow result under async tools, on Claude Opus 4.8 and newer models. The remaining general optional tool properties are all refused on this entry. That includes `strict`, `defer_loading`, `allowed_callers` and `eager_input_streaming`, and sending any of them makes the API respond with a 400 error.